Revenue at a specialty coffee roaster rose last quarter, and the founder asks her financial analyst whether they sold more bags or simply charged more. She also wants a balance sheet and cash flow statement laid out in the standard way.

Anthropic's Finance & Accounting plugin has two skills for this. The `variance-analysis` skill covers variance decomposition techniques, namely price/volume and rate/mix, along with materiality thresholds, narrative generation and waterfall charts. Price/volume is the split the founder is asking about. The `financial-statements` skill covers income statement, balance sheet and cash flow statement formats, with GAAP presentation (generally accepted accounting principles) and flux analysis methodology. The plugin runs in Cowork, for which it is primarily designed, and in Claude Code; its README says qualified financial professionals should review outputs before use in financial reporting.